**Q: Our nightly job submits Claude API requests through Batches rather than live. Can it keep naming a required tool after we switch to Claude Mythos 5.1?**

It can't. Batches gets no exemption: a request whose `tool_choice` is `{"type": "any"}` (use some tool) or `{"type": "tool", "name": "..."}` (use this tool) fails with a 400 on Claude Mythos 5.1. Sending it to `count_tokens` fails the same way.

The restriction covers Claude Fable 5.2, Claude Mythos 5.2, Claude Fable 5.1, Claude Mythos 5.1, Claude Opus 5.6, Claude Opus 5.5, Claude Sonnet 5.6 and Claude Sonnet 5.5. On these models two types remain usable: `auto`, where Claude decides, and `none`, which rules tools out. For your job, use `auto`, ask for the tool in the prompt, and resubmit items whose response has no call.